Every request from a furniture-assembly helper starts with the same long parts catalog, and its developer is about to compare Claude models, effort levels and thinking settings for speed. In a measured latency search on the Claude API, caching gets settled before that sweep begins. The test is small: take one representative request shape and time it cold, then cached, with repeats. If caching is kept, it joins the baseline, the current setup that every other configuration is compared with. A timing on one request shows only seconds, though, so caching still has to meet the eval, the project's scored test tasks. Because this search is what turned caching on for the helper, its first pass over the tasks carries one extra baseline without caching.